The connector entry in Claude Tag named simply "Datadog" is for US1, Datadog's default site, with the API host `api.datadoghq.com`. Three more entries cover the other US sites: Datadog (US3) uses `api.us3.datadoghq.com`, Datadog (US5) uses `api.us5.datadoghq.com`, and Datadog (US1-FED) uses `api.ddog-gov.com`. Select the entry that matches the Datadog account's site, because a key only works against its own site.